**I've already come across Anthropic's "AI Fluency: Framework & Foundations". How does the small business course relate to it?**

The Claude Academy course "AI Fluency for small businesses" builds on "AI Fluency: Framework & Foundations" and adapts it specifically for the small business context. Three features of that context drive the adaptation: limited resources, business accountabilities, and customer experience, each of which creates unique considerations for collaborating with AI. The small business course touches the foundational concepts only lightly, so participants who want a deeper understanding should complete Framework & Foundations first.